**Q: I'd like to poke at the `ant` CLI by hand against the fake API that the tests use, without kicking off the whole test suite. Can I start that server separately?**

You can. The anthropics/anthropic-cli repository has a script for running its mock server yourself:

```sh
$ ./scripts/mock
```

This is the mock server, set up from the OpenAPI spec, that the repository's tests run against. The test script, `./scripts/test`, manages it most of the time, but `./scripts/mock` lets a contributor run it directly. CONTRIBUTING.md gives your situation as its example: running the `ant` Claude Platform CLI against the mock server manually.